A developer building an admin console for a fleet-tracking product shows a green "verified" badge beside any Claude Platform Activity Feed event that has a `transparency_log_leaf_index` field. The shortcut took one line of code, and it is wrong.

That field belongs to the Access Transparency transparency log, a beta append-only record served by the Compliance API. On an Access Transparency event, `transparency_log_leaf_index` gives the event's position in the organization's log, counted from zero, so the first entry has index 0. It tells a verifier where to look and proves nothing by being present. Before treating an event as committed, he must always verify inclusion. An inclusion proof shows that the specific event sits at its position under a checkpoint, the signed statement committing to the log's contents. The badge should appear only after that proof passes.